**Worked example: summarizing an in-memory report with Claude in Rust**

A Rust job renders a monthly report as a PDF and keeps the result in a variable called `bytes`. The team wants `claude-opus-5-6` to summarize it. The Files API in the Anthropic Rust SDK accepts data straight from memory, so the job uses `Upload::from_bytes`, giving it the bytes and the filename `"report.pdf"`, and declares the type with `content_type()` just as an upload from disk would.

```rust
use anthropic::Upload;
use anthropic::types::messages::{ContentBlockParam, DocumentBlockParam};

let upload = Upload::from_bytes(bytes, "report.pdf").content_type("application/pdf");
let file = client.files().upload(upload).await?;

let question = MessageParam::user([
    DocumentBlockParam::from_file_id(&file.id).into(),
    ContentBlockParam::text("Summarize this report."),
]);
let params = MessageCreateParams::new("claude-opus-5-6", [question], 16000);
let summary = client.messages().create(params).await?;
println!("{}", summary.text());
```

The user message has two parts. First comes the document block, which names the uploaded PDF by ID; its type, like `ContentBlockParam`, comes from `anthropic::types::messages`, and `.into()` converts it for the array. Second comes the text block with the request. `MessageCreateParams::new` then takes the model, the messages and `16000`, and the regular `client.messages().create` call sends them, with `.text()` yielding the reply.

Had the job produced a chart image instead, the first block would be built with `ImageBlockParam::from_file_id`, because that constructor is the one for uploaded images.